A product designer who works closely with an Android team wants help walking through a new checkout flow and collecting pictures of each screen. Before adding anything to Claude, he asks a teammate which tools would deal with the app's interface, and what else comes in the package.

Replicant MCP, an Android MCP server listed in the Claude marketplace, has three UI tools: `ui-query`, `ui-action` and `ui-capture`. The plugin automates UI interactions through accessibility services and can capture screenshots, which are the two abilities the designer needs for his walkthrough. He would request them through natural conversation with Claude.

As for the rest of the package, two more tools are named `cache` and `rtfm`. Together with the three UI tools, they account for five of the 14 tools in Replicant MCP. The other nine have names that begin with `adb-`, `emulator-` or `gradle-`.